# Decision guide: which input-token limiter for a Claude API workspace?

The Claude API's beta Set Workspace Rate Limits endpoint (`POST /v1/organizations/workspaces/{workspace_id}/rate_limits/{rate_limit_id}`) accepts two limiter types that measure input tokens. They differ in how they treat cache reads, meaning input tokens read from the cache.

| Limiter type | Cache reads |
|---|---|
| `input_tokens_per_minute` | Counted, along with every other input token |
| `input_tokens_per_minute_cache_aware` | Not counted |

**Should the workspace be measured the way the organization is?** On current models, the organization's input-token limit usually has the `input_tokens_per_minute_cache_aware` type. Picking that type for the workspace usually means both limits ignore cache reads.

**Should every input token count?** `input_tokens_per_minute` caps total input, cached or not. The cost falls on workloads that rely on caching. Since cache reads use up this limit, it can reject requests that read mostly from the cache even while the organization's limit still has room.

**Is the aim to replace the organization's limit?** Neither type does that. A workspace limit of either kind operates alongside the organization's limit, so a request is subject to both.

**Is the aim to give the workspace more capacity than the organization has?** An override is the wrong tool. A value above the organization's own limit gets stored, yet the organization limit remains in force and the lower of the two is enforced.

A team whose requests read mostly from the cache, and that wants a ceiling on its uncached input, would send a body like this one, where the number is only an illustration:

```json
{"limits": [{"type": "input_tokens_per_minute_cache_aware", "value": 40000}]}
```